When the users of a Claude-based product can describe whatever feature, fix, or script they need and receive code along with explanations, the product is a coding assistant in its typical form. Claude Platform has two classes for offerings, promptable and non-promptable, and assigns them based on the abilities of end customers. The typical coding assistant lands in the promptable class.